Claude for Outlook, the Claude add-in for the Outlook inbox and calendar, leaves the replies that it drafts unsent. Anthropic's Claude changelog puts it in one sentence: "Drafts stay unsent in the compose pane." A user who asks the add-in for a reply therefore finds the draft waiting in Outlook's compose pane, not already delivered to the recipient.